**Q: I'm designing a database table for uploads. What comes back when I upload something to the Claude Files API?**

The upload response is a file object that includes eight fields. Here is an example for a PDF:

```json
{
  "id": "file_011CNha8iCJcU1wXNR6q4V8w",
  "type": "file",
  "filename": "document.pdf",
  "mime_type": "application/pdf",
  "size_bytes": 1024000,
  "created_at": "2025-01-01T00:00:00Z",
  "downloadable": false,
  "expires_at": null
}
```

The `id` is the value that you later pass as `file_id` in Messages requests. `type` is `"file"`, while `filename`, `mime_type` and `size_bytes` describe the uploaded content, and `created_at` holds the creation timestamp. For files that you upload, `downloadable` is `false`. Make the column for `expires_at` nullable, because that field can be `null`, as it is here.